Daniel runs customer support for a furniture retailer. Whenever someone mentions AI agents that work with a whole team, he pictures the question-and-answer bot he already knows, and he cannot say whether the two are really different things. He needs to be able to tell them apart before he discusses plans with his director.

Claude Academy's course "Building Effective Human Agent Teams (Beta)" lists this skill among its learning outcomes: by the end, learners can distinguish the capabilities of a multiplayer agent from those of a traditional chatbot. The term "multiplayer" refers to AI used as part of a human-agent team, in contrast to single-player mode, where AI is a trusty assistant asked to help with tasks. The course is in beta, is aimed at team leads like Daniel, and needs no technical background.